Most visitors to a museum's audio-guide builder never trigger the slow narration job. The developer plans to add the pausing tool to requests only once a job starts, and to drop it after the job ends.

Both halves of that plan cause trouble with async tools on the Claude API. Any request whose `messages` hold a running result (a `tool_result` with `"status": "running"`) or a late result (a later `tool_result` for the same call) must have the wait tool entry. That stays true after every call has ended. Adding the entry midway also changes `tools`, which affects prompt caching and preserved thinking.

Put the entry on the conversation's first request, then keep it on each later request that sends `tools`:

```json
{ "type": "wait_20261101", "name": "wait", "max_wait_seconds": 600 }
```

Async tools require a model that supports them.